**An assumption about purged secrets that doesn't carry over**

Code written for hosted Claude Managed Agents can treat a retired credential's secret as purged. Once the application runs against a self-hosted server with a secret manager, the secret might still exist. The deletion can fail inside the secret manager without failing your request. Even a deletion that works leaves the secret recoverable in Azure Key Vault and AWS Secrets Manager for as long as the recovery period lasts. The operation to review in your code is archiving a vault or credential.